A corporate development manager is running a sale with several bidders. A new bidder joined this morning and needs access to the documents, while another has dropped out and the manager wants that bidder's link gone.

The Papermark plugin for Claude manages share links with three tools: `create_link`, `get_link` and `delete_link`. A share link is a secure link to material kept in Papermark, whose data rooms are workspaces for deal documents. The tool names cover creating a link, getting one, and deleting one.

According to Papermark's Claude marketplace listing, users can generate secure share links in natural language, with expiration dates, NDAs (non-disclosure agreements) and dynamic watermarks. The manager can ask Claude for a new link for the incoming bidder, and the plugin's `delete_link` tool matches the job of removing the old one.